**Q: When an API call kills my conversation in the TypeScript Agent SDK, where do I find the HTTP status code?**

Read `api_error_status` on the `SDKResultMessage`, the final message with `type: "result"`. It holds the HTTP status code of the API error that terminated the conversation. The field is declared on the success arm, meaning results with `subtype: "success"`, which can still carry `is_error: true` after a failed API request. The error arm doesn't declare it.

Its type is `number | null` and it is optional. When the turn ended without an API error, the field is either absent or `null`, so handle both cases. A loose comparison with `null` covers them:

```typescript
if (message.type === "result" && message.subtype === "success") {
  if (message.api_error_status != null) {
    console.error("API error status:", message.api_error_status);
  }
}
```